Lena tests web forms for a living and relies on her coding assistant's browser features. One morning at work those features are gone, though she changed nothing on her laptop. She asks a colleague whether her install is broken.

One explanation lies with her organization. Claude Code 2.1.260 changed Claude in Chrome to follow the organization's Claude in Chrome admin setting. When an admin turns that setting off, three things are unavailable in Claude Code:

- the `--chrome` flag
- the `/chrome` command
- the browser tools

If all three disappeared for Lena on 2.1.260, the admin setting is the thing to check. The person to ask is the admin who manages it, since that setting decides whether these features are available.